Creating meetings in bulk through the Zoom REST API runs into a ceiling of 100 creates/updates per day for each user. Staying under the per-second rate limits does not lift it, because this hard per-user cap is a separate constraint. The suggested way to handle bulk work is to spread the meetings over several host users instead of scheduling them all under one. Both the cap and the advice appear in the Zoom plugin's `build-zoom-rest-api-app` skill, in Anthropic's `anthropics/knowledge-work-plugins` repository.